A consultant has built a Zoom reporting tool for a client and needs to know who at the company can approve it and how much it will reach. The zoom-oauth skill in the partner-built Zoom plugin (anthropics/knowledge-work-plugins) separates two kinds of apps in its description of user authorization.

A user-level app can be authorized by any individual user, and its access is scoped to that person. An account-level app must be authorized by a user with admin permissions, and it gets account-wide access through admin scopes, a scope being a permission attached to the token.

If the report covers only the person running it, a user-level app fits and any employee can approve it. If it must cover the whole account, the consultant needs an account-level app and a user with admin permissions to authorize it.